Capping one Claude response at 4096 tokens in Python means passing `max_tokens=4096` next to the model ID and the list of messages. The cap applies to that single response. The May 8, 2024 Claude Cookbook notebook about sampling past max tokens sets `MODEL_NAME = "claude-haiku-4-5"`, the ID of the legacy Claude Haiku 4.5, and makes a call of this form, where `client` is an `anthropic.Anthropic()` instance:

```python
message = client.messages.create(model=MODEL_NAME, max_tokens=4096, messages=[{"role": "user", "content": "..."}])
```

The method that carries these arguments is `client.messages.create` from the Anthropic Python SDK.